# Questions and answers: signing in and out of Claude Code

The answers describe changes in Claude Code 2.1.347, released December 14, 2026.

**Can employees sign in with the company identity provider without a helper script?**
Yes. The release added company sign-in through device management. Once an admin puts `inferenceIdpOidc` and `ANTHROPIC_BASE_URL` in managed settings, people authenticate through the identity provider with no `apiKeyHelper` script.

**How do I learn that my Enterprise Admin Console sign-in is about to expire?**
A warning was added for the final 7 days. It shows at startup and on stderr in `claude -p`, and `claude auth status` gives it as a date.

**I use an API key. Can I open my work in Claude Desktop?**
Both `/desktop` and `claude --desktop` were added for API key and Console account sign-ins. Before `/desktop` copies a session to Claude Desktop, it asks you.

**Does being signed in to Claude affect the files that Claude saves?**
It affects files saved from connectors and the web. On macOS and Linux, they became readable only by you. macOS and Windows also began marking them as downloaded.

**What happens to my MCP server logins when I sign out?**
`/logout` and `claude auth logout` were changed to ask MCP servers to revoke recently used logins where possible. Some servers also sign you out on your other computers. If a login could not be revoked, a new warning names it.